**Where to find a pattern for live help on complex forms**

A developer who wants support agents to walk customers through a complicated form as they fill it in, with visual assistance and with privacy protection on the shared view, can find a worked pattern in Anthropic's knowledge-work-plugins GitHub repository. Inside the partner-built Zoom plugin, the `skills/general/use-cases` folder holds a guide on this real-time, privacy-protected co-browsing scenario. Its title is Form Completion Assistant with Co-Browsing.